**`httpx2` and `pydantic` come with the Python `mcp` package**

`httpx2` is the HTTP client that the Python SDK for the Model Context Protocol (MCP) itself depends on, and `pydantic` is the library the SDK uses for schemas. Installing `mcp` brings in both of them, so neither needs its own install step. With SDK 2.4.0 or higher, a server file can import them as soon as `uv add "mcp[cli]"` has run:

```python
import httpx2
from pydantic import BaseModel, Field
```